When a paralegal left the law office where Aisha handles HR, Aisha removed him from the firm's Claude Team plan and ticked off her checklist. She assumed this also cut his access to a document-signing app he had entered with his Claude account.

It didn't. With signing in to other apps with Claude, which is in beta on Team and Enterprise plans, removing a user from the organization doesn't unlink the apps they signed in to, and it doesn't close their accounts with those apps. The link belongs to the user, not to the organization. Aisha's off-boarding checklist needs an extra step: remove the departing person from each app as well. Owners don't see a list of the apps users signed in to, so she can't pull that list from Claude.